**Q: srt-proxy: 400 vs 421, what triggers each?**

Both are refusals that srt-proxy, the standalone HTTP proxy of Anthropic's Sandbox Runtime, generates itself, and the `X-Deny-Reason` header names the cause.

A 400 carries `bad_request`. It covers a request that the decider (the separate process that approves traffic) cannot be asked about, a malformed request target, an HTTP/1.1 request without Host, and a request head past 2 MiB.

A 421 carries `misdirected` and concerns names. The proxy sends it when the Host header, the TLS server name or an absolute-form authority does not name the target, and also when the server name could not be read.